Farah Wang runs support operations at a software company. Her team wants Claude, working in their Slack channel, to reach a fixed collection of things: a couple of code repositories, some connected tools, a few web domains and the credentials those need. She would rather give the collection one name than think about each piece separately.

Claude Tag has an object for this, called a Bundle. A Bundle is a named set of access that Claude can use in a Slack channel or across a Slack workspace. It covers five kinds of access: connectors, Plugins, repositories, credentials and domains. In the beta Claude Tag API, a Bundle appears as a `BetaClaudeTagBundle` object, and Farah's engineers can create one with `POST /v1/organizations/claude_tag/bundles`. She can also create it in claude.ai. Either way, the Bundle carries a `display_name`, such as "Support engineering".